**What's the model ID for Claude Sonnet 5, and what does it cost? I heard the launch price was temporary.**

Use `claude-sonnet-5` as the model ID on the Claude API. Anthropic launched Claude Sonnet 5 on June 30, 2026 at $2 / $10 USD per MTok (million tokens). That price was labeled introductory at launch, which is probably what you heard, but it didn't expire: on August 10, 2026 the same $2 / $10 became the standard price. For sizing your requests, Claude Sonnet 5 has a 1M token context window and can produce up to 128k output tokens.